Not having to restate a brand voice, a data schema or an approval process on each turn is one sign of what Anthropic's deployment guide calls agency. The guide describes Claude keeping that context for the length of a task and going from spreadsheet to slides to memo as a colleague would. Agency in this sense is the guide's answer to what separates Claude Cowork, Anthropic's desktop surface for knowledge work, from a chat window.